**What are the srv and ccd-cli folders under ~/.claude/remote?**

*New to all this! After using an SSH remote session from Claude Desktop, I noticed `~/.claude/remote/srv/` and `~/.claude/remote/ccd-cli/` in my home directory on the server. I didn't create them. Where did they come from?*

Claude Desktop created those copies. An SSH remote session needs a remote server and the Claude Code engine running on the host. Until an administrator turns on `sshHostProgramsPreinstalled`, the device management key for hosts where both programs are preinstalled, Claude Desktop puts its own copies in the SSH user's home directory, in those two folders. They remain after the key is turned on. Remove yours only when every device connecting to the host has the key on and no work runs from the copies.